**Python 3.9 and the `anthropic` package**

Python 3.9 is below the minimum for the `anthropic` Python SDK 1.x, which needs Python 3.10 or later. On 3.9, `pip` goes on selecting the final 0.x release, so existing code keeps working until the project decides to move. Raising the floor means checking each place that declares or tests 3.9: `requires-python = ">=3.9"`, trove classifiers (the package metadata labels that list supported versions), a `3.9` entry in the CI matrix, tox or nox environments, and a `python:3.9` base image.